**Finding where one model stops and another begins in a Messages response**

A single response from the Claude API's beta `POST /v1/messages` endpoint can hold output from more than one model, when a model runs, declines, and a fallback model takes over. The boundary between the two outputs is visible inside `content` as a block whose `type` is `"fallback"`, known as `BetaFallbackBlock`. Code that reads this block gets the declining model from `from`, the model that continues from `to`, and the reason for the switch from `trigger`.